A 404 Not Found status is the Compliance API's reply when a Claude Enterprise organization asks for a remote session transcript that the messages endpoint will not serve. It covers sessions whose status is `pending`, sessions that do not exist, sessions that have been deleted, and sessions that belong to an organization your key cannot read. All of these cases produce the same status code from `/v1/compliance/apps/sessions/remote/{session_id}/messages`.